**Worked example: interpreting rows from `anthropic_beta_effective_spend_limits`**

The Anthropic Terraform provider, in public beta, includes the data source `anthropic_beta_effective_spend_limits`, which returns a list called `items`. Every item has nine read-only attributes: `actor`, `amount`, `auto_raise`, `currency`, `period`, `period_to_date_spend`, `scope`, `source` and `spend_limit_id`. This example uses four of them, with illustrative values for one member.

| `period` | `currency` | `amount` | `period_to_date_spend` |
|---|---|---|---|
| "monthly" | "USD" | "50000" | "12050.5" |
| "daily" | "USD" | `null` | "0" |

Begin with `currency`, the ISO 4217 code of the organization's billing currency. It sets the unit for both money columns, which are strings in the currency's minor unit, meaning cents for USD.

The monthly row has an effective limit of 50,000 cents, or $500. An `amount` is always a non-negative integer decimal string when a limit applies. Spend so far in the month is 12,050.5 cents, or $120.505. The half cent is legitimate: metered usage is not rounded to whole cents, and `period_to_date_spend` may carry up to three decimal places.

The daily row needs more care. Its `null` amount means that no limit applies for the daily period only. Each period resolves independently, so this member is still capped by the monthly limit. Its `"0"` is ambiguous as well, because `period_to_date_spend` reads as `"0"` when the spend reading is temporarily unavailable.

The `period` attribute names the period for which a row's limit and spend are reported. Besides "monthly" and "daily", its third available value is "weekly".